**Protected paths: how srt applies the deny**

A protected path, in the Windows (alpha) profile read grant of Anthropic Sandbox Runtime (srt), is a location holding credentials, keys or tokens that is denied explicitly to the sandbox group. The deny is written before anything is granted. Where the commonest of these directories do not exist yet, they are created empty so that they can carry the deny. A sandbox session cannot grant read access to a protected path, to anything inside one, or to a directory above one.